# How tool use arrived in the Anthropic TypeScript SDK

Tool use lets a Claude response contain a `tool_use` block that asks for a tool to be called, with the outcome returned in a `tool_result`. The Anthropic TypeScript SDK (anthropic-sdk-typescript) gained this ability in stages between April 2024 and February 2025.

**The beta.** Version 0.20.0, released on 2024-04-04, introduced tool use as a beta. Six weeks later, version 0.21.0 (2024-05-16) extended it in three ways: it added the `tool_choice` parameter, it accepted image block params inside `tool_result.content`, and it brought streaming to `tool_use` blocks.

**General availability.** On 2024-05-30, version 0.22.0 made tool use generally available, including on third-party platforms. That release added tools support for Bedrock, for Vertex and for streaming. It also introduced aliases for the stream event types, each carrying a `Raw` prefix.

**Ways to restrict tools.** Two later releases added controls that are easy to confuse. Support for disabling parallel tool use came in version 0.28.0 (2024-10-04). Support for disabling tool calls came separately, in version 0.39.0 (2025-02-28).

**Computer use.** Version 0.30.0 (2024-10-22) added a new model together with the `computer-use-2024-10-22` beta. In the same release, the Bedrock and Vertex clients each gained a `beta.messages.create()` method.

| Version | Date | Tool-related addition |
|---|---|---|
| 0.20.0 | 2024-04-04 | Tool use beta |
| 0.21.0 | 2024-05-16 | `tool_choice`, images in tool results, `tool_use` streaming |
| 0.22.0 | 2024-05-30 | Tool use generally available |
| 0.28.0 | 2024-10-04 | Disabling parallel tool use |
| 0.30.0 | 2024-10-22 | `computer-use-2024-10-22` beta |
| 0.39.0 | 2025-02-28 | Disabling tool calls |